**Can Claude pick up a half-written tool call where it left off if I include the partial block in my follow-up request?**

Don't include it. With strict tool use on the Claude API (`strict: true` on the tool definition), a streamed call can be cut off partway, which leaves its `tool_use` block open. An open block must not be sent back in the next request.

You can recognize one by the missing `content_block_stop` event. Its input is truncated and it is the final block of the response, and the stream closes with `schema_enforcement_failed`, an early stop like `max_tokens`, or an `error` event. Track which blocks closed while you stream, and drop the open one when you build the next request's `messages`. If the stop reason was `schema_enforcement_failed`, discard the whole response and run none of its calls.